**Checking my memory: Anthropic's 2026 Agentic Coding Trends Report says security should be designed in from the start of an agentic system, correct?**

Correct. The fourth of the 2026 priorities in Anthropic's 2026 Agentic Coding Trends Report is embedding security architecture as a part of agentic system design from the earliest stages. Timing is part of the recommendation: security architecture belongs in the design itself, starting when that design begins. The report puts this among four areas it says demand immediate attention from organizations, alongside multi-agent coordination, scaling human-agent oversight and extending agentic coding beyond engineering.